**Bash tool and zero data retention**

The Claude API bash tool (`bash_20250124`) is eligible for zero data retention (ZDR). It is a client-side tool that runs in the developer's environment: Claude requests a shell command, and the developer's application executes it in a bash session the application owns. The eligibility comes with a condition, because restrictions apply to Covered Models.